**Onboarding letter: who is calling our verdict service?**

Welcome to the team. You will help run our AI security server, the HTTPS service that Anthropic calls through Inference hooks (a Claude Enterprise feature) to get an allow or deny verdict on governed requests. Here is what to know about the traffic that reaches it.

Every call originates from `160.79.104.0/21` or `153.61.216.0/21`. Both belong to Anthropic's published outbound IP ranges, and our firewall admits exactly those two blocks. Anthropic publishes inbound ranges on the same page; please don't substitute them, because they don't cover all of these addresses.

Passing the firewall proves little about a request. Anthropic uses those blocks for egress traffic unrelated to Inference hooks, so the allowlist only shrinks our exposure. We verify the `webhook-signature` header on each request regardless of where it came from.

A delivery may reach us on its second try. If a connection attempt fails, Anthropic waits 100ms and tries one more time, with the same `webhook-id`, the same signature and whatever remains of the original timeout. Nothing is resent after we have answered.

Some requests contain no user content at all. A prompt whose `source.application` is `config-test` is the synthetic prompt behind the **Test connection** button. Anthropic also uses it as a recovery probe: when sustained failures on our side trip the circuit breaker and normal traffic stops, this prompt starts arriving 3 minutes after the trip, no more than about once a minute. It is signed in the usual way, so verify it and return an ordinary verdict. That duty would apply even to a server built only for file frames.